Uploading two or three recently filed motions is the example of an easy win that Anthropic's legal-clinic plugin (claude-for-legal repository) gives for a thinly configured law school clinic, because it sharpens the `/draft` command on the clinic's formatting conventions. Claude is directed to name such a win, together with the single largest gap, and to warn that the other skills will produce generic output until the professor adds materials. This happens at the end of the cold-start-interview skill whenever the clinic's practice profile carries the LIMITED DATA flag, which marks a setup with fewer than 10 shared materials.